SEP-2322, the Model Context Protocol (MCP) proposal on Multi Round-Trip Requests created on 2026-02-03, reports that a storage layer shared across all server instances was the main way to solve a routing problem in elicitation, where a server asks the client for more information during a tool call. The shared layer let multiple instances match an elicitation response that arrived at one instance with the original, ongoing tool call on a different instance.